`/code-review` is a command you run inside a Claude Code session to have Claude review your branch locally. It remains an option when your plan doesn't include Code Review, the managed service that a Claude organization turns on to have Claude review pull requests in GitHub repositories.

```text
/code-review
```